**Clearing an item from your follow-up list with ✅**

A finished commitment stops showing up in your weekly list once you add a ✅ reaction for it, while everything else returns the next Monday. That is the behavior of a scheduled follow-up sweep in Claude Tag, where Claude works in Slack. It applies when you have asked Claude, in a channel with just the two of you, to post your unfinished commitments every Monday and keep listing them until you mark each with ✅. The list covers commitments recorded in that channel.